**I want to report how long connector requests wait and group requesters by decision. Which fields should I use?**

The Connector Request object in the Claude Admin API's Connectors API (beta, Claude Enterprise only) has three RFC 3339 timestamps. `created_at` is when the earliest of its current requesters asked, `latest_requested_at` is when a member most recently asked, and `resolved_at` is when the decision that `status` reports was made. `resolved_at` is null while the request is `pending`.

For grouping, use `resolution_id` (prefixed `rsln_`). It identifies the decision that `status` reports and is the same on every requester that decision answered. Expect null while `pending`, and also when the decision was made before decisions had identifiers, so a null value alone doesn't mean the request is undecided.